Over its life, an agent in Claude Managed Agents is made once, possibly revised, inspected for its history, and eventually archived. Ruby code finds a method for each stage in one beta namespace, `client.beta.agents`. Making the agent is `create`. Revising it is `update`, looking through its versions is `versions.list`, and archiving it is `archive`. Keep the ID that comes back at creation, because the other three methods all expect it in first position, without a keyword.

| Stage | Ruby call |
|---|---|
| Make | `client.beta.agents.create(...)` |
| Change | `client.beta.agents.update(agent.id, ...)` |
| List versions | `client.beta.agents.versions.list(agent.id)` |
| Archive | `client.beta.agents.archive(agent.id)` |